An employee with a company-owned, enrolled iPhone can still be signed out of Claude for Intune moments after signing in. Claude for Intune is Anthropic's managed iOS app for Enterprise organizations using Microsoft Intune, and an App Store installation of it may be treated as unmanaged despite the enrollment. If the app-protection policy covers only Intune-managed devices, it passes over that installation. The fix is to let the policy reach unmanaged devices, including in fleets with no personal phones, by removing that limit from the device-type setting or the assignment filter.